**Q: After all that analysis, who actually decides what happens next? Does Claude pick a course of action?**

The lawyer picks. The reg-gap-analysis skill in the privacy-legal plugin of Anthropic's claude-for-legal repository ends with a next-steps decision tree, a set of options that follows the `## Outputs` section of the plugin's CLAUDE.md configuration file. There are five default branches: draft the X, escalate, get more facts, watch and wait, and something else. The skill treats these as "a starting point, not a lock-in," and tells Claude to customize the options to what the gap analysis just produced. In the skill's words, "The tree is the output; the lawyer picks."